Counsel at a hardware distributor worries that a legal tool will treat his company like a software business. The cold-start interview skill of the corporate-legal plugin, in Anthropic's anthropics/claude-for-legal repository, addresses that in Part 1, the company profile. When no authority document has been uploaded, it asks "What does [your company] do?" and calls the answer the single most important context. Its reason is that a SaaS vendor's playbook, a hardware distributor's playbook and a services firm's playbook are completely different. He doesn't have to type a description. He can paste a link to the company website, its "about" page, its Wikipedia article or its latest 10-K for Claude to extract from. He can also give one sentence on what the company sells, to whom, and how: direct sales, channel, marketplace or subscription.